Whether you prefer API calls or a guided screen, the Google Cloud issuer and federation rule values for Claude API Workload Identity Federation do not change. They can go to the Admin API, or into a Claude Console wizard that registers the issuer, creates a service account and creates the rule for you. To reach that wizard, visit `platform.claude.com/keys/workload-identity`, click **Connect workload**, and choose the **Google Cloud** tile.